**Java dev here: what's the filter for "only files this session produced"?** Claude Managed Agents finished a report for me, and I can't tell how to narrow the file list to that run.

Use the Files API list operation with the session ID as the scope. The parameter is `scope_id`, spelled `scopeId` in Java, `scopeID` in PHP, and `ScopeID` in C# and Go. Each listed file has an ID, and you download the file by that ID.

Managed Agents is in beta, and this filter requires the `managed-agents-2026-04-01` beta header on the list request itself. For that reason, the SDK and CLI examples send the list call through the `beta` namespace and pass the header explicitly.